Node, Python, msys2 `curl` and git on its OpenSSL backend each bring their own TLS stack, and the Anthropic Sandbox Runtime (srt) gives them a trust bundle when they run in its Windows sandbox. It sets environment variables such as `SSL_CERT_FILE`, `GIT_SSL_CAINFO`, `NODE_EXTRA_CA_CERTS`, `CARGO_HTTP_CAINFO` and `CURL_CA_BUNDLE`, and the bundle is the one already used on Linux and macOS. Because the sandbox account has to read the file, its path joins the session's `allowRead` grant. This mechanism is called the env-var trust layer.